Early access to capabilities that have not yet entered the standard Claude API is granted per request through beta headers. Keeping thinking valid after the API summarizes older turns, known as compaction and preserved thinking, is one such capability, offered on select models, and it needs `compact-2026-09-04`. A request can carry several beta headers. Setting `prefix_mismatch_behavior`, which controls what happens to a thinking block that no longer matches its conversation, needs a second one, as this Python list for the `betas` argument shows:

```python
BETAS = ["compact-2026-09-04", "thinking-binding-controls-2026-08-01"]
```